**Q: I'm new to the single-agent-loop-kit repo and found a PLAN.md buried under the support-desk example. What am I looking at?**

That file, `examples/support-desk/example-run/plan/PLAN.md` in the GitHub repository anthropics/single-agent-loop-kit, is the "Single loop plan" written by an audit dated 2026-10-08. The audit covered the support-desk example, which is the system of a made-up retailer named Tamberwick Home. The plan holds a verdict for each subagent, the eval, and the worklist of changes.

The measured results are no longer in it. They were removed after the run, along with the result lines. The README in the `example-run` folder has the command that prints them from the recorded logs. That README also advises reading the example run after your own audit, because the plan gives away the verdicts.